Grouping by product is how the Security posture page arranges controls, and the Compliance API's Security posture response lacks the information to recreate that arrangement, since the page's groups do not derive from sections alone. A client that wants subtotals can still produce them, with rows that will not line up with the page's. It does so by counting on the single grouping field that the response has, `section`.